# Three misconceptions about switching off mods in Claude Code

A mod is a plugin whose JavaScript or TypeScript hooks run inside Claude Code. Users install some mods, and others are built in. Mixing up the two kinds leads to these mistakes.

## "`disableAllHooks` turns off every mod."

Consider this `~/.claude/settings.json`:

```json
{
  "disableAllHooks": true
}
```

It stops the mods you installed, along with your settings hooks and custom status line. What your organization manages keeps running, and so do built-in mods. The `--bare` and `--safe-mode` flags don't stop built-in mods either. For most built-in mods, the off switch is disabling them in `/plugin`.

## "Disabling the telemetry mod turns off analytics."

`cc-plugin-telemetry` has a specific job: sending the analytics records that some mods log. It is on wherever Claude Code's own analytics are on. If you disable it in `/plugin`, Claude Code's own analytics stay on. Setting `DISABLE_TELEMETRY` stops the mod and those analytics together.

## "A user can disable any built-in mod."

`cc-plugin-sec-default` is the exception. In sessions where this guard loads, it protects what your organization manages from the mods a user installs, and a user has no way to turn it off. An administrator sets the order in managed settings.

## Who decides for an organization

Managed settings are where administrators determine whether mods run at all and which ones are allowed. Administrators aren't limited to allowing and blocking, since they can also write a mod of their own to enforce a policy. When an organization's `allowManagedModsOnly` option stops a mod, the plugin stays installed, and its skills, commands, agents, and MCP servers still load.